Colleen is counsel for a business that sells equipment to government agencies, and it is being sold in an asset deal. She suspects that some permissions needed to transfer its contracts appear nowhere in the purchase agreement.

The material-contract-schedule skill in the corporate-legal plugin of Anthropic's claude-for-legal repository addresses this. It notes that deal structure (stock, asset or merger) can change how a prong, meaning one test within the Material Contract definition, is interpreted. It also notes that regulated-industry overlays (healthcare, defense, financial services, telecom, government contracting) can add consent requirements that live outside the purchase agreement. If a deal involves any of those overlays, the skill tells Claude to research the applicable anti-assignment or novation rules and cite the controlling rule. Its examples are federal contracts, government contracting novation and sector-specific consent statutes.